A junior accountant named Tomasz asks Claude to pull figures from a leadership folder in SharePoint, and Claude can't read anything there. He can't open that folder himself either, but he had assumed an AI assistant might see more of the company's files than he does.

That isn't how the Microsoft 365 connector works. All of its access is delegated, which means Claude acts on behalf of the person who connected the account. Claude can read or change only what Tomasz's own Microsoft 365 account can already read or change. If his account has no access to a site, a file, or a mailbox, Claude has none through the connector. The same limit covers changes: Claude can't edit a document that his account isn't able to edit. To have Claude work with that folder, Tomasz's Microsoft 365 account must first have access to it.